# Design note: running Claude Code 2.1.248 on Bedrock, Vertex or Foundry

**Context.** A team runs Claude Code through a cloud provider and wants to know which workflows it could rely on once version 2.1.248 shipped on August 27, 2026.

**Loops.** The release made two parts of `/loop` always available, including on Bedrock, Vertex and Foundry: the self-paced dynamic mode and the no-prompt autonomous default.

**Sessions that talk to each other.** Cross-session messaging, through the `SendMessage` and `ListAgents` tools, was added on all three providers and for sessions with telemetry disabled. The scope was sessions on the same machine, so the design should keep cooperating sessions together on one host.

**Reply routing.** A subagent, which is a worker inside a session, should not be designed to wait for an answer from another session. Any reply to its `SendMessage` was delivered to the parent session's conversation, and from 2.1.248 the tool result stated this.

**Server-managed settings.** A Bedrock, Vertex or third-party provider was among the reasons these settings weren't fetched, as was a custom `ANTHROPIC_BASE_URL`. The release added a line in `/doctor` and `/status` that gave the reason or explained a load failure, plus a startup warning when loading failed. Include `/status` in setup checks.

**Log monitoring.** If the team runs its own OpenTelemetry (OTel) collector, review alerts that match `[3P telemetry] OTEL diag error`. In 2.1.248, Anthropic telemetry export failures stopped using that text and were logged at debug level as `[Anthropic telemetry]`, so that they would not look like a collector failure.